Owen is writing retry logic for a tutoring service's note-editing tool. A guarded save has just been rejected because the note changed, and he hopes to pull the latest text straight out of the rejection and try again.

That text isn't there. In the beta Memories API for Claude Managed Agents, the `memory_precondition_failed_error`, returned with HTTP status 409 when a request's precondition doesn't hold, does not include the memory's current state. Its fields are `type` and an optional `message`. Before retrying, the caller should retrieve the memory:

```
GET /v1/memory_stores/{memory_store_id}/memories/{memory_id}
```

This shows the memory's current content and its `content_sha256`, the hash of that content. Owen's handler therefore takes three steps: catch the error, retrieve the memory, and retry using the content and hash he just read.